Dmitri is moving a ski resort's chatbot from hand-written tool definitions to schema helpers. His old definitions carried two extra API settings, and he assumes he must spread the helper's output into a new object to add them back.

That workaround isn't needed. In the Anthropic TypeScript SDK, the beta helpers `betaZodTool`, `betaStandardSchemaTool` and `betaTool` accept every other field of the tool definition in addition to `name`, `inputSchema`, `description` and `run`. Those extra fields keep the names they have in the API, such as `cache_control` with its underscore, and the helper sends them as given. Dmitri writes `strict` and `cache_control` directly in the same object.

```ts
const weatherTool = betaZodTool({
  name: 'get_weather',
  inputSchema: z.object({ location: z.string() }),
  description: 'Get the current weather in a given location',
  strict: true,
  cache_control: { type: 'ephemeral' },
  run: async (input) => `The weather in ${input.location} is 72°F`,
});
```